Postmortem is Phase 4, the last phase, of the incident-response skill in Anthropic's Engineering plugin. It produces a blameless postmortem document, meaning one focused on systems and processes rather than individuals. The document includes a reconstruction of the incident's timeline, a root cause analysis using the 5 whys (five successive "why" questions that lead from the symptom to the root cause), and action items that each have an owner.